**Managed Agents plus OpenTelemetry spans from the Anthropic SDK: where?**

*Short answer, please. Any model restrictions too.*

Three platforms list it as available: the Claude API, Claude Platform on AWS, and Claude Models on Google Cloud (Anthropic managed). All models work on each of the three.

For Managed Agents, SDK tracing means a span for each request your code sends, such as an event sent to a session. The Python, TypeScript, and Go SDKs add a span for each tool that their session tool runner runs.

The other four supported platforms list only the Messages API for SDK tracing. Those are Amazon Bedrock, Amazon Bedrock (bedrock-runtime), Claude Models on Google Cloud (Google managed), and Microsoft Foundry.